The cold-start interview of the commercial-legal plugin, in Anthropic's claude-for-legal repository, breaks AI/ML training rights into seven dimensions and asks for a playbook position on each:

1. Explicit training grants
2. Implicit grants via privacy-policy incorporation
3. Anonymization standard
4. Competitive contamination
5. Opt-out scope and durability
6. Output ownership
7. Downstream regulatory chain

They match the seven-point sub-checklist that the plugin's review skill runs on this clause.